Omar has a crowded sidebar in the Claude Desktop Code tab and would rather not hunt for yesterday's authentication work. From a local session, meaning a conversation running on his own machine, he can ask Claude to bring it up beside the current one. He types "Open auth-fix in split view." Split view shows two sessions side by side, and the request works for another local or SSH session on Claude Desktop v8.23656.0 or later. An approval card may appear first.

One side effect matters to him. Any work that would resume if he opened the session himself resumes as well when Claude opens it. Omar quit Desktop in the middle of a turn in auth-fix, so that interrupted turn picks up again, and it runs in the permission mode of auth-fix.